**Code review: from resolved clusters to a NetworkX graph**

This Python follows the Claude Cookbook knowledge graph guide of March 23, 2026. `resolve` asks `claude-sonnet-5-5` to group names of one entity type into `Cluster` objects, each with a `canonical` name and `aliases`. `raw_entities` and `raw_relations` hold the extraction results.

```python
alias_to_canonical = {}
canonical_info = {}
for etype in ENTITY_TYPES:
    entities_of_type = [e for e in raw_entities if e["type"] == etype]
    if not entities_of_type:
        continue
    try:
        clusters = resolve(etype, entities_of_type)
    except anthropic.APIError as e:
        clusters = [
            Cluster(canonical=n, aliases=[n]) for n in {x["name"] for x in entities_of_type}
        ]
    for cluster in clusters:
        canonical_info[cluster.canonical] = {"type": etype, "aliases": cluster.aliases}
        for alias in cluster.aliases:
            alias_to_canonical[alias] = cluster.canonical

G = nx.MultiDiGraph()
# node creation omitted
for r in raw_relations:
    src = alias_to_canonical.get(r["source"])
    tgt = alias_to_canonical.get(r["target"])
    if src and tgt and src != tgt:
        G.add_edge(src, tgt, predicate=r["predicate"], source_doc=r["source_doc"])
```

**Error handling: approved.** A failed call for one type falls back to one cluster per name, and both dictionaries are still filled.

**Graph class: approved.** `nx.MultiDiGraph()` keeps several predicates between one pair, such as "launched from" and "operated by", and preserves direction.

**Edge guard: approved.** Both endpoints are rewritten to canonical names, and an edge is stored, with its predicate and originating document, only if both resolve and differ.

**Unmatched names: change requested for production.** The `except` branch covers failed calls only. A successful response can still omit a name from every cluster, leaving it with no `alias_to_canonical` entry, and the name then vanishes from the graph silently. Add a single-element cluster for each unmatched name.

**Node creation: confirm.** Nodes should carry their type, description, deduplicated document list and mention count.